# FAQ: Claude features across AWS, Google Cloud, and Microsoft Foundry

These answers cover platform availability that Anthropic announced between October 7 and October 15, 2026.

**Where could developers call Claude Haiku 5.5 at launch?**
On October 7, 2026, `claude-haiku-5-5` became available on five platforms: the Claude API, Claude in Amazon Bedrock, Claude Platform on AWS, Claude Models on Google Cloud (Google managed), and Claude in Microsoft Foundry. Anthropic described it as its most capable model tuned for high-volume and latency-sensitive work. It offered adaptive thinking with the effort parameter, up to 128k output tokens, and a context window of 1M tokens.

**Does Claude Haiku 5.5 use the same computer use identifier everywhere?**
It does not. `computer_20250124` returns a 400 error on Claude Haiku 5.5, and the replacement depends on the platform:

| Platform | Replacement |
|---|---|
| Claude API | `computer_toolset_20260801` toolset |
| Google Cloud | `computer_toolset_20260801` toolset |
| Amazon Bedrock | `computer_20251124` |

A codebase that targets both Amazon Bedrock and the Claude API therefore has to select the identifier by platform.

**Can a Microsoft Foundry customer use fast mode?**
Fast mode for Claude Opus 5.5 reached Claude in Microsoft Foundry on October 15, 2026. The announcement covered deployments hosted on Azure, so a team should confirm where its deployment is hosted.

**Are Claude Managed Agents scheduled deployments offered on AWS?**
They became available on Claude Platform on AWS on October 14, 2026. Claude Platform on AWS and Claude in Amazon Bedrock are listed as separate platforms, and this announcement named Claude Platform on AWS.